The equity-research plugin in Anthropic's Claude for Financial Services covers coverage and publishing, and four of its skills deal with earnings, initiations and models. earnings-analysis (`/earnings`) writes post-earnings quarterly update reports. earnings-preview (`/earnings-preview`) handles pre-earnings scenario analysis and key metrics. initiating-coverage (`/initiate`) produces what the repository calls institutional-quality initiation reports. model-update (`/model-update`) updates financial models with new data.